Including `diagnostics` in a Claude API request is the opt-in for cache diagnostics, the feature that explains prompt cache misses. For a request that carries the object, the API stores a lightweight fingerprint keyed by the response `id`. For a request that omits it, the API stores nothing. Send the object on every turn, starting with the first:

```json
"diagnostics": {"previous_message_id": null}
```